A lab technician attaches a large file of sensor readings and asks Claude for averages per instrument. Claude can read the file but can't run a script over it, so he has been computing the numbers in a spreadsheet and pasting them back.

The missing piece is advanced file analysis. When it is on, Claude in Chat in Claude Desktop on third-party (3P) can run code in a local sandbox against attached files. In a conversation inside a project, the code can also run against files in the project's folders, which helps if the readings arrive as many files in one folder.

With advanced file analysis off, the sandbox VM is never started for Chat. With it on, code runs only inside the sandbox and never on the host itself. Chat has no shell access to his machine in either case.